Two mistakes can follow from sending the wrong identifier on a customer-paid Claude request. If it points to a different customer of the same platform, that customer gets the charge. If it points to a profile that was never linked, the API returns a 403 error, and this can happen while the customer sees Linked beside the platform in the Claude Console. Under Anthropic's linked billing beta, both are avoided by sending the same user profile ID that was used to start the link.